**Client authentication, operator service account, default workspace**

Client authentication, an operator service account and a default workspace are the three things an OAuth app needs for Linked billing on Claude Platform. Linked billing is the beta Claude API feature through which a customer approves the app and then pays for requests from their own Claude organization. The operator service account is the identity the developer's back end sends those requests as. All three must be in place before the app links or bills a customer.